Generating designs before the posting calendar has been approved is called the largest source of wasted work, so Checkpoint 1 may never be skipped. The generation budget, meaning the total number of designs, is likewise put to the owner for approval at pre-flight, ahead of Stage 1. Email rows stay out of Canva entirely, enforced by looking at the `Path` column again before each API call. All three are approval gates in Anthropic's canva-creator skill, part of the small-business plugin.